Automatic identification of pay outliers and retention risks is available when a company's HRIS (human resources information system) is connected. Under that condition, Claude is directed to pull current compensation data for employees and use it for band analysis. The connector is written as the placeholder `~~HRIS` in the skill that defines this behavior, `/comp-analysis` from Anthropic's HR plugin.